**If `accumulator.message()` returned without throwing, I figure the tool calls inside are safe to execute. My Java code runs them straight away. Any flaw in that?**

Yes. In the Anthropic Java SDK, `MessageAccumulator` assembles Claude's final message from stream events, and `message()` throws when the stream wasn't read to its end. Getting past that check says nothing about whether the tool arguments are sound. When tool input is cut off, or isn't valid JSON, it comes back as `{}`, an empty object.

So add two checks before you run a tool. Look at `stopReason()` to see why the response ended, and inspect the input itself. For example, if a weather lookup tool needs a city and receives `{}`, your code should catch that instead of executing the call with no arguments.